**Fallback model chains and Claude Code subagents**

A fallback model chain, once configured in Claude Code, keeps a subagent (an assistant handling a delegated task in its own context window) running through failures the chain covers, such as its model being unavailable. Claude Code moves the subagent to the first model in the chain that accepts the request, and the work continues where it would otherwise have ended on the error. Only failures covered by the chain trigger the switch. When the subagent finishes on a fallback model, its report begins with this line:

```text
⚠ This agent switched to <model> because its earlier model could not be used.
```